**Extra fields on `betaZodTool`, `betaStandardSchemaTool` and `betaTool`**

`betaZodTool`, `betaStandardSchemaTool` and `betaTool`, three beta tool helpers in the Anthropic TypeScript SDK, accept more than `name`, `inputSchema`, `description` and `run`. Every other field of the tool definition can be passed too. Those fields keep the names they have in the API, and the helper sends them as given. `strict` and `cache_control` are two examples.

```ts
const weatherTool = betaZodTool({
  name: 'get_weather',
  inputSchema: z.object({ location: z.string() }),
  description: 'Get the current weather in a given location',
  strict: true,
  cache_control: { type: 'ephemeral' },
  run: async (input) => `The weather in ${input.location} is 72°F`,
});
```